# Self-test: planning a self-hosted Claude Managed Agents rollout

Try each scenario before reading its answer. All of them concern a self-hosted Claude Managed Agents server.

**1. Your company already routes model traffic through an internal gateway. Can agents use it?**

Yes. A self-hosted server lets you pick the inference provider, an option that hosted Managed Agents lacks. Model calls may be sent to your own model gateway, to a cloud provider, or to the Claude API. Features such as web tools and fast mode depend on that choice.

**2. You want roles to follow the groups in your identity provider, but a build pipeline authenticates with the server API key. Will single sign-on break the pipeline?**

No. With this optional, self-hosted-only feature, the server takes tokens from an OpenID Connect identity provider and maps groups to roles, while the server API key remains valid.

**3. A scheduled deployment ran without trouble on the hosted service. Is it safe to recreate it unchanged?**

Not without checking. Your server places extra limits on scheduled deployments. Review what one can use, and find out under which conditions a run is late or skipped.

**4. An MCP connection failed, and although the MCP server is healthy again, the agent's tools from it are still absent. What should you try?**

Start a new session. The server doesn't retry some failed MCP connections, so waiting in the existing session might not bring the missing tools back.

**5. A result from that MCP server comes to 12 MiB. What reaches the model?**

An error. The limit is 8 MiB, and larger MCP tool results are refused.